An organization running Claude Desktop on third-party (3P) might want to block a few Claude models while leaving the rest open, even those its provider introduces in the future. The way to do that is to list only the unwanted models in the `deniedModels` key. Blocking the whole Opus family, for instance, takes `{"deniedModels": ["opus"]}`. Support begins with version 20.10192.0, and older versions don't recognize the key, so the device update comes before the configuration change.